**Disabling an organization webhook from the command line**

To change an organization-owned webhook endpoint in the Claude API from a shell, put the endpoint ID in the path, pass the API key as a bearer token, and list the changes in the JSON body. This example stops deliveries, and events that occur while the endpoint is disabled are never delivered:

```bash
curl https://api.anthropic.com/v1/organizations/webhooks/$WEBHOOK_ENDPOINT_ID \
    -H 'Content-Type: application/json' \
    -H 'anthropic-version: 2026-10-21' \
    -H 'anthropic-beta: webhooks-2026-10-07' \
    -H "Authorization: Bearer $ANTHROPIC_API_KEY" \
    -d '{"state": "disabled"}'
```

The operation is Update Organization Webhook Endpoint. It is in beta, depends on Anthropic enabling the organization, and is unavailable under HIPAA readiness.